**Skeptical question: if Claude wrote the code, isn't the security-guidance plugin in Claude Code just Claude marking its own homework?**

The instance that wrote the code is not asked to grade itself. The check that runs on each file edit is a deterministic string match, with no model involved at all.

The other two layers, the end-of-turn review and the review of commits and pushes that Claude makes, each run as a separate Claude call with a fresh context and a security-focused prompt. That reviewer begins from the diff, has no investment in the approach originally chosen, and is told only to find problems. Its findings go back to the writing Claude to address. The review model can still miss issues.